Self-hosted Claude Managed Agents is available by request. An organization that wants to run the Managed Agents server on its own infrastructure asks its Anthropic account team for access. Someone who belongs to a Claude Console organization that was already granted access takes a different route: sign in to the Claude Console at https://platform.claude.com, switch to the organization that holds the access, and then reload the self-hosted documentation page.